A mobile developer building a test client for a demo shop has to decide which message to show for each kind of failure, so she needs to know how the server tells them apart. For tinyshop, the sample shop service in Anthropic's claude-cookbooks repository, rule 28 of `RULES.md`, the only rule under its "API" heading, maps each case to a status code:

- Bad input answers 400.
- A forbidden action answers 403.
- An unknown id answers 404.
- Missing stock answers 409.

The rule ends: "None of these ever answers 500." Her client can branch on those four numbers. If she asks for an order id that does not exist, or for more units than are in stock, and receives a 500, the sample code has broken the rule.